The mechanism gate is the third adoption gate in an eval-driven Claude cost-reduction search. It requires that the predicted mechanism, the stated reason a change should save money, appears in the measurements. Take a prompt edit proposed with the claim "this edit removes duplicate lookups." To pass, the runs must show fewer tool calls. A lower bill alone does not satisfy the gate.